The company newsletter guide in the internal-comms skill of Anthropic's anthropics/skills repository gives Claude a loose target for length: "maybe ~20-25 bullet points long." It also states how the update will be delivered, namely through Slack and email, and asks Claude to shape the newsletter so that it is consumable in those two channels.